**How to start drafting with the doc-coauthoring skill**

This guide is for someone entering Stage 2, "Refinement & Structure", of the doc-coauthoring skill from Anthropic's anthropics/skills GitHub repository. It describes what the skill instructs Claude to do and how you take part.

1. **Settle the outline.** If you don't know what sections you need, say so. The skill has Claude propose 3-5 sections based on your document type and template, then ask whether that works or whether you want to adjust it.

2. **Look over the scaffold.** Once you agree on a structure, Claude creates a skeleton containing all the section headers with placeholder text like "[To be written]" or "[Content here]". If it has artifact access, it makes an artifact with `create_file` and gives you the link. Otherwise you get a markdown file in the working directory with a fitting name, for example `technical-spec.md` or `decision-doc.md`.

3. **Answer the clarifying questions.** Each section opens with 5-10 specific questions about its contents, drawn from your context and that section's purpose. You can reply in shorthand or simply point out what is important to cover.

4. **Describe your changes.** When the first section is drafted, Claude asks you to say what to change instead of editing the document yourself, because that helps it learn your style for future sections. The skill's sample requests are "Make the third paragraph more concise" and "Remove the X bullet - already covered by Y".